**Questions and answers about what AnythingMCP lets Claude reach**

*What does AnythingMCP do?*
It takes the APIs that a business already depends on and presents them to Claude as MCP tools, which are tools offered through the Model Context Protocol. AnythingMCP is listed in the Claude marketplace.

*Does the user need to write a connector?*
No. AnythingMCP ships 180+ ready-made connectors that take one click each, and any REST, SOAP, GraphQL or SQL API can be turned into MCP tools as well.

*Which messaging and social services are covered?*
The listing names six: Telegram, WhatsApp Business, Discord, Reddit, Pinterest and LINE.

*Is open data available too?*
Yes. AnythingMCP's open-data connectors include Deutsche Bahn, Destatis, Handelsregister, OpenPLZ, Companies House, Nominatim and NINA.

*What kinds of questions does the listing suggest?*
It offers five prompts to try with Claude. Two concern the user's own business records: which weclapp quotations are still open and older than two weeks, and which Etsy listings sold last week. The other three are lookups: today's yield on the 10-year Bund, whether DE811569869 is a valid EU VAT number, and whether any civil-protection warnings are active in Germany right now.

*Are the named connectors the whole catalog?*
They are not. After its groups of named connectors, the AnythingMCP listing adds "…and many more."